# Troubleshooting: your spreadsheet shows retries on Claude Opus 5.5 costing more than Anthropic reports

**What you see.** You model a retry policy for a coding agent on Claude Opus 5.5, and two passes come out dearer than one pass at `high` effort. Anthropic's figures on its SWE-bench Pro subset show a two-pass policy that is cheaper.

**Check 1: the effort of the first pass.** Effort is the per-request setting that exchanges cost for intelligence, and the starting level decides the result.

| Policy | Solved | Cost (USD) |
| --- | --- | --- |
| `low`, then `high` on failures | 96.4% to 97.5% | about $0.17 |
| `medium`, then `high` on failures | 96.0% to 97.1% | about $0.24 |
| `high`, then `high` on failures | 96.9% | $0.31 |
| `high` once | 94.8% to 95.8% | $0.29 |

Ranges span run pairings. Starting at `high` and retrying does cost more than a single pass. Starting at `low` beat the single pass on both columns, and the pricier starting points brought no clear gain in tasks solved.

**Check 2: what the second pass covers.** Only the first pass's failures go to `high`. A formula that re-runs every task describes a different policy.

**Check 3: how prompt tokens are priced.** Anthropic priced these runs the way a customer's organization is metered with prompt caching. For each request, the prior prompt counted as a cache read and the new tokens as a 5-minute cache write. The counts came from the runs' own usage records and were checked against a customer ledger. A sheet that prices the prompt differently will not reproduce these dollar amounts.

**If the sheet also lists Claude Fable 5.2.** Its costs apply the same metering to each attempt's token totals instead of request by request, so they are estimates.